After an administrator's managed settings start requiring the Claude apps gateway on a machine, a Claude Code session without a gateway sign-in can't get model responses. The user may simply not have signed in again since the policy arrived. Running `/login` and completing the **Cloud gateway** screen gives the session the sign-in it lacks. Until that happens, model requests fail with the message `Not signed in to the Cloud gateway — run /login.`